**Q: Our CA expires in about four months. Claude Enterprise MCP tunnel, "Your own CA" option. Act now or wait?**

Act now. Under the "Your own CA" certificate option, the certificate authority (CA) has to be replaced more than 90 days before its expiry date, so four months out leaves you roughly a month of room.

Don't use the warning in claude.ai as your cue. The tunnel's page only warns 30 days before the last valid connect token or CA expires, which is well past the deadline for this option. Read the exact date on the tunnel's page and count back from it. A tunnel can hold more than one CA, so deploy the new one first and have an Owner revoke the old one afterward.